**What happens to one HTTP request: a Managed Agents user message and its spans**

Suppose a Python worker talks to Claude Managed Agents without the Anthropic SDK. While one of its OpenTelemetry spans is active, it runs this code:

```python
import os
import httpx2
from opentelemetry.trace.propagation.tracecontext import TraceContextTextMapPropagator

headers = {
    "x-api-key": os.environ["ANTHROPIC_API_KEY"],
    "anthropic-version": "2026-10-21",
    "anthropic-beta": "managed-agents-2026-04-01",
    "content-type": "application/json",
}
TraceContextTextMapPropagator().inject(headers)

httpx2.post(
    f"https://api.anthropic.com/v1/sessions/{os.environ['SESSION_ID']}/events",
    headers=headers,
    json={
        "events": [
            {
                "type": "user.message",
                "content": [{"type": "text", "text": "Summarize the open issues"}],
            },
        ],
    },
)
```

**In the worker.** The dict starts with four headers: the API key, the API version, the Managed Agents beta header and the content type. The `inject` call then copies the active span's trace context into the same dict, before the POST to the session's `events` URL.

**At the API, question one: are spans emitted?** The Claude API reads trace context from the W3C `traceparent` header. If the sampled flag in it is off, the API leaves out the request's span and everything under it.

**Question two: which trace do they join?** With the worker's context in the header, the API spans nest under the worker's span. Remove the `inject` line and the default applies: the spans form their own trace.

**Question three: where are they sent?** Nothing in the request names an observability platform. A destination, configured in the organization, supplies an OTLP endpoint and covers certain workspaces. The API looks at the workspace where the session runs and sends the spans to every enabled destination covering it. A destination that is disabled, or that covers only other workspaces, isn't among the recipients.